**Per-customer access tokens and who lacks one**

A per-customer access token in Linked billing (Claude Platform OAuth, beta) is an OAuth credential that can bill only the customer it belongs to. It suits code you don't fully control, such as an agent's sandbox or a single-tenant deployment. One group is excluded: a customer who approved only the deprecated scope has no access token of their own, so there is no such credential to use for that customer.